**Turning off spinner tips, and seeing which model replied**

*Two small things in Claude Code. The tips next to the spinner distract me, and after switching models mid-session I can't tell which one wrote which reply. Any fix for either?*

Claude Code 1.0.112, released September 12, 2025, addressed both. It added the `spinnerTipsEnabled` setting for disabling spinner tips. It also changed transcript mode to show the model used to generate each assistant message, so every reply could be traced to its model. In 1.0.112 the key for transcript mode was Ctrl+R, but the next release, 1.0.113 (September 13, 2025), moved that keybinding to Ctrl+O.